Four development tools, Falco, Viceroy, Fastlike and XVCL, each have their own skill in a plugin that Fastly made for coding agents. Two more skills, one on Fastly platform knowledge and one on Fastly CLI operations, bring the total to six. All of them belong to the Fastly Agent Toolkit, which is listed in the Claude plugin marketplace.